**Q: What does putting an LLM gateway in front of Claude Code actually get us?**

It gives your organization one place to manage five things. An LLM gateway sits between Claude Code and the model provider, and it centralizes:

- **Credentials**: the provider key stays server-side, and developers hold gateway credentials.
- **Usage tracking**: usage is attributed by developer or team.
- **Cost controls**: budgets and rate limits are enforced in one place.
- **Audit logging**: every model request is logged for compliance.
- **Provider switching**: the provider changes in gateway configuration without touching developer machines.

The first four apply whether the upstream is Anthropic's API or a cloud provider. Provider switching also depends on the gateway exposing a single Anthropic-format endpoint regardless of upstream. In exchange, your organization has to operate the gateway and keep it updated.